**Q: One of our members says she can no longer share her Claude.ai project with a new teammate. Can I check whether an organization setting was changed?**

Yes. Claude.ai has an organization-level project sharing setting that decides whether members can share projects with new recipients, meaning people, groups, or the whole organization. The Claude Compliance API records a change to it. Call `GET /v1/compliance/activities`, find the `ClaudeOrganizationSettingsUpdated` activities, and search their `updates` arrays for an entry with type `claude_ai_project_sharing_enabled` (the `ClaudeAIProjectSharingEnabled` object).

```json
{
  "type": "claude_ai_project_sharing_enabled",
  "current_value": false,
  "previous_value": true
}
```

Both `current_value` and `previous_value` are optional and may be a boolean or null. Keep paging until `has_more` is `false`, since a page can hold fewer than `limit` activities while more remain.